# True or False? Three Claims About Nested Values and Output in `ant`

Each statement concerns `ant`, Anthropic's command-line tool for the Claude API, where a quoted `"@path"` string can pull a local file into a request.

**Claim 1: "A file reference works only at the top level of a request."** False. A reference deep inside a structured flag value is expanded, which is how a local PDF reaches Claude in a document block:

```sh
ant messages create --model claude-opus-5-6 --max-tokens 1024 \
  --message '{role: user, content: [
    {type: document, source: {type: base64, media_type: application/pdf, data: "@./scan.pdf"}},
    {type: text, text: "Extract the text from this scanned document."}
  ]}'
```

**Claim 2: "So any nested string in a stdin body can be loaded from a file."** False as well. Certain nullable strings inside an object are exceptions. On `ant beta:sessions create`, a Managed Agents beta command, an `@path` placed in `agent.system` through stdin arrives as the path itself. Supplying the object on the command line solves it, with the agent's ID in place of `...`:

```sh
--agent '{type: agent_with_overrides, id: ..., system: "@./prompt.txt"}'
```

**Claim 3: "The answer text should be selected by block type, not by position."** True. A reply from `claude-opus-5-6` can begin with a thinking block, so the first item in `content` is not reliably the text. Append this to the command from Claim 1:

```sh
--transform 'content.#(type=="text").text' -r
```

`--transform` takes a GJSON path, here one that matches the block whose `type` is `text`, and `-r` prints the resulting string unquoted.